After asking Claude to prepare a Claude Code cloud environment for his game server project, Tomasz sees a card appear in the conversation listing proposed settings. He is tempted to click through it the way he would dismiss a notification.

That card is how Claude presents its proposal for a cloud environment, the configuration that cloud sessions run in. Accepting it saves everything on it to the environment, so Tomasz should read it beforehand. Any setup script, the script that runs before Claude starts working, deserves a careful read because it runs as root. He should also scan the card for a key, token, or password. If it holds one that he doesn't want Claude's commands to be able to read, the right move is to decline the card.